Java code that sets or reads file expiry in the Claude Files API should call `client.files()` and omit the beta header, which needs Anthropic Java SDK 2.56.0 or later. Older code behaves differently: its requests get the expiry value back for files that have one and not for the rest. The cause of that conditional behavior is the header `files-api-2025-04-14`, which is no longer needed now that the Files API is out of beta.